**Q: Can Claude for Manufacturing tone down the wording of a finding a little while it redacts our 8D? Ours reads pretty harshly.**

The root-cause-capa skill rules that out. It says the redaction pass must not soften the finding, because redaction exists only to remove information the customer should not have from the 8D, the root-cause and corrective-action report. Its example is the statement "the process was out of control from 08:20". Rewriting that as "a process variation was observed" is not a redaction, since the second sentence makes a different claim, and that claim is not true. Items such as cost or personnel names come out, while the finding keeps its meaning.